Every gym that uses a class-booking agent has its own record saying which site rule applies, and some records are incomplete. The developer worries that a blank entry will let the agent browse anywhere.

Anthropic's beta browser toolset, in the Python and TypeScript SDKs, was designed with this mistake in mind. Passing `url_policy=None` in Python, or `urlPolicy: null` in TypeScript, makes the SDK refuse every `navigate` call to a URL. The reason is that an empty value read from configuration shouldn't be able to leave URLs unchecked by accident.

TypeScript has one gap. A value of `undefined` leaves the option unset, the same as not passing it, and then the SDK checks no URL. Converting a missing value to `null` closes the gap. Here `MyBrowser` is the developer's driver class and `gym` is the loaded record.

```typescript
const browser = new MyBrowser(backend, { urlPolicy: gym.urlPolicy ?? null });
```